The permission mode in Claude Code Desktop, the Code tab of the Claude desktop app, sets how much Claude can do without asking for approval. The modes include Auto, where a background classifier blocks risky actions; Manual, where Claude asks before edits or commands; Accept edits, where file edits are accepted automatically; and Plan, where Claude proposes an approach first. The current mode appears in the row under the prompt box. The Code tab is available with a Pro, Max, Ultra, Team, or Enterprise subscription.